A researcher uses one language model to grade another's summaries and worries that the grader may be skewing her scores. She wants to know what a review would actually examine. In Anthropic's eval-audit-and-sweep skill, from anthropics/cwc-workshops, Claude is told to read `references/audit.md` before acting on Phase 1, the audit of an existing eval. That file is a health-check checklist with four areas: task design, harness design, metrics hygiene, and grader design. Grader design includes LLM-judge biases, the area her worry falls under, since an LLM judge is a model used to score outputs. The file also covers how to report findings in measured, non-dogmatic language, so it shapes the tone of the report as well as the checks.